**Tool domains of the Automox MCP server**

The Automox MCP (Model Context Protocol) server for Claude organizes its 133 tools into 18 domains, meaning subject areas of the Automox environment. Its Claude marketplace listing names ten of them: devices, policies, patches, groups, webhooks, worklets, vulnerability sync, audit, reports and Splashtop remote control. The list closes with "and more", so these ten are only part of the 18.